For a team retrospective, engineering manager Aiko wants to quote only what Claude actually wrote during a session. Her script collects every message with the assistant role and assumes that all of them qualify.

The role alone doesn't settle it. The Compliance API's local session messages endpoint, `GET /v1/compliance/apps/sessions/local/{local_session_id}/messages`, gives each message a `provenance` field. The type `client_asserted` marks assistant content that the client supplied as conversation history, as opposed to content Claude produced during this session. Its `content` shows what the model received, but its authorship is not verified. On an assistant message, a null `provenance` means content Claude produced during the session, so her Python filter becomes:

```python
produced = [m for m in response["data"]
            if m["role"] == "assistant" and m["provenance"] is None]
```

`client_asserted` never appears on user-role messages. It can result from normal request or client processing, so Aiko shouldn't assume that someone edited the history.